When an application wants a session thread's events delivered as a stream instead of as a list, the Claude API's beta sessions endpoints provide a dedicated route. The caller identifies the thread by putting the session ID and then the thread ID into the path, and sends a GET request to the `/stream` segment beneath them:

```
GET /v1/sessions/{session_id}/threads/{thread_id}/stream
```

This endpoint goes by the name Stream Session Thread Events.